**Q: Before calling the Claude API to add a skill version, I check the skill ID against a fixed-length regex that starts with `skill_`. That's safe, right?**

It isn't safe. The format and length of skill IDs may change over time, so a strict pattern could one day reject a valid ID. An ID such as `skill_01JAbcdefghijklmnopqrstuvw` is an example, and its shape is not a guarantee.

The beta Create Skill Version endpoint, `POST /v1/skills/{skill_id}/versions`, has exactly one path parameter, `skill_id`. It is a string that serves as the unique identifier for the skill, and it tells the API which skill receives the new version. Keep the ID as a plain string and place it in the path without making assumptions about its length or prefix.